**Q: Finance wants a hard ceiling on our bill for Claude Desktop on 3P. Will the per-user token cap give us that?**

It won't. The key `inferenceMaxTokensPerWindow` ("Max tokens per window", since version 1.2581.0) caps each user's input and output tokens per window of time, but cached tokens do not count toward it, so it does not cap your bill. A user with two devices can also have a separate count on each.

The key still limits per-user usage. It takes an integer of 1 or more, and leaving it unset means no limit. It has no effect unless you also set `inferenceTokenWindowHours`, which gives the length of each window in hours.